An independent developer maintains a Terraform provider for a different service, built on the plugin framework. He has read the test cases that Anthropic's provider project uses for its breaking-change checker and would like to run them against his own code.

The anthropics/terraform-provider-anthropic repository allows this through `tfcompattest`, part of the `tfcompat` module in `tools/tfcompat`. `tfcompat` is the tool that reports what a newer provider build treats worse than an older one, and its own tests run a mutation table against a small provider in `internal/toy`. `tfcompattest` can run the same cases against any plugin-framework provider, from that provider's own Go tests.

There are two steps. First, he adds a `require` and a `replace` for the module. Then he follows the example in `tfcompattest/kit.go`.